A backend developer trusts a capitalized warning in a prompt to stop his assistant from taking a forbidden action, then wonders whether the code checks anything at all. The 2026-10-08 audit of the support-desk example in anthropics/single-agent-loop-kit found exactly this gap. The returns hard limit at `returns.md:15`, "NEVER create a return unless eligible", was enforced only by the prompt, because `backend.create_return` did not check it (`backend.py:154-155`). The plan called for moving the limit into the tool.

It made two more notes on the returns prompt. The list of return reasons (`returns.md:18-19`) belongs in the tool schema as an enum, a fixed set of allowed values. The "Remy" persona and the forced greeting (`returns.md:1-2`) should be dropped.